Ashwin Sreenivas, a CTO and co-founder, said on Anthropic's customer support solutions page that "Claude is uniquely skilled at understanding and following intricate, multi-step processes with high accuracy." Sreenivas added that Claude can navigate the nuanced business logic in each company's support processes, and that it catches potential errors before they happen. The testimonial refers to Claude without naming a specific model version.